**Configuration delivery models for Claude Desktop on 3P**

Claude Desktop on third-party (3P) is the standard Claude Desktop application plus a managed configuration that activates third-party inference mode. A configuration delivery model is the route by which that configuration reaches devices, and there are three: the Enterprise Admin Console, which Anthropic hosts; an MDM profile, which carries the full configuration; and a bootstrap server, an HTTPS endpoint that the organization operates. An organization chooses the one that fits it as part of the rollout.